Four years of working in security had not given Larisa Cavallaro the grasp of security standards she said she later gained. Alongside that understanding, the Zapier AI Automation Engineer picked up handling unfamiliar file types, pushing code to GitLab and hosting projects on Vercel. She attributed this unexpected learning to her use of Claude Cowork, in Anthropic's Q&A with Zapier's marketing and engineering staff.